A SIEM rule that expects an event every time a claude.ai Security posture attestation lapses will miss cases. Automatic endings, which happen without a person acting, are only sometimes recorded. The three actions that a person takes are recorded: attesting to a control, changing an attestation, and clearing one. An attestation here is a person's statement on how the organization stands on a recommended control. These records of who changed what, and at what time, come from the Activity Feed in the Compliance API, where they are called activities or events.